A model may send a browser action with a field absent, a value in the wrong shape, or a `wait` or `hold_key` `duration` beyond what your driver can handle. The Anthropic TypeScript SDK does not catch these cases for `browser_toolset_20260801`, its beta browser toolset. Its checks stop at confirming a string `url` for `navigate` and lists of strings for the `paths` and `document_ids` of `file_upload`. The driver detects the remaining problems and reports each by throwing `ToolError`, which is imported from `@anthropic-ai/sdk/helpers/beta/toolsets`.